**`status` and `status_detail`**

`status` is a required enum on every row of the variant manifest in Anthropic's claude-for-manufacturing plugin. Its five values are `generated`, `regeneration_failed`, `skipped`, `hand_authored` and `reused_existing`. A companion field, `status_detail`, is a string or null, and it is required whenever the status is anything other than `generated`, to say why the variant failed or was skipped.

```yaml
status: generated
status_detail: null
```